**Third-party data flows in a HIPAA-enabled Claude Enterprise organization**

Data that moves between Claude Enterprise and a third party through an integration is outside Anthropic's Business Associate Agreement (BAA), even in an organization whose Primary Owner has accepted the agreement. The integrations affected are Claude in Chrome, MCPs/Connectors, and the search feature known as "Ask Your Org", whose name is Enterprise Search. One more feature in this group is available in Claude Enterprise while lacking BAA coverage, and that feature is Skills.